Seeding with `initial_events` in Claude Managed Agents is equivalent to creating a session and posting the same events to the send-events endpoint immediately afterwards. The per-event content rules of that endpoint apply unchanged. The platform takes the events in list order, validates each one, assigns it an ID on the server and persists it, and all of this finishes before the create response returns. The accepted event types are narrower, though: only `user.message` and `user.define_outcome`.